Three small apps at a coworking company answer member questions: a PHP booking page, a Ruby billing bot and a Rust door-access logger. The lead wants to move all three from "any region with capacity" to US-only routing and fears three rewrites.

On Amazon Bedrock's `bedrock-runtime` endpoint, routing is chosen by a prefix on the model ID. For Claude Opus 4.6, the PHP, Ruby and Rust Anthropic SDK request code stays as it is, and the ID changes:

- `global.anthropic.claude-opus-4-6-v1` selects global cross-region inference, which routes dynamically to regions with capacity.
- `us.anthropic.claude-opus-4-6-v1` selects the US regional endpoint (CRIS).

The request must go to a region that `us.` covers, such as `us-west-2`. Regional endpoints cost 10 percent more than global ones on Claude 4.5 and later models outside AWS GovCloud. Pin the SDK version too, because models numbered 4.6 or lower don't support API version `2026-10-21` on Bedrock.